Dmitri writes game tooling entirely in VS Code. His studio manages Claude Code from the Enterprise Admin Console and sends model requests through an Amazon Bedrock proxy that signs people in with the studio's identity provider. He has already run `claude auth login`, and a colleague who works in the terminal told him to type `/login` next.

That second sign-in works differently for VS Code users. When it goes through the organization's identity provider, Google, or Microsoft Entra ID, developers who use VS Code run this command in a terminal instead of `/login`:

```text
claude auth login --organization-gateway
```

One more step applies to Dmitri's setup. With an Amazon Bedrock proxy, developers who use VS Code start the conversation again after the sign-in, so he does that once the command finishes.